**I'm listing a month of local sessions via the Compliance API and get the retention overrides 503. Can I export at least part of it tonight?**

You can try by asking for less. On the list endpoint for local sessions (sessions run on users' machines), narrow the `created_at` window until the request succeeds. Export what that window returns, record the range you left out, and export that skipped range separately on a later run.

The alternative is to retry later from the beginning, without the `page` parameter. Avoid parking the walk on a saved token: a list page token older than 24 hours is still accepted but is re-evaluated against the current retention boundary, so it can skip sessions. Waiting in a loop is a poor fit too, since this error can persist for an extended period.